**Restarting Connect storage after an earlier setup file**

**Connect storage** must be started again when a bucket for Enterprise Frontier Safeguards (EFS, in beta) has never passed **Test setup** and its roles have fixed names like `anthropic-efs-ingest`. Those names come from an earlier setup file. Anthropic doesn't accept such a new bucket, and changing the roles doesn't help.

1. Delete the storage destination.
2. Use a new bucket name and the dialog's file or values. With Terraform, use a new folder, and don't apply in the earlier one.
3. Remove the earlier roles if no other bucket uses them, then delete the unused bucket.